**PDF toolbox in Managed Agents cloud sandboxes? Need to read existing PDFs and typeset new ones.**

Both directions are covered in a Claude Managed Agents (beta) `cloud` sandbox, with nothing to install.

For processing existing PDFs on the command line, the agent has the Poppler utilities (`pdftotext` and `pdftoppm`) and `qpdf`. From Python, it can use the pypdf library, which is installed only for the default `python3` interpreter (Python 3.11) and not for the other Python versions.

For typesetting, TeX Live is installed, including `pdflatex`, `xelatex` and `latexmk`.

All of this is part of the pre-installed set for `cloud` environments on Anthropic-managed infrastructure. A self-hosted sandbox does not inherit it and has whatever your worker provides.